**Q: Am I right that a background command started in my Claude Code terminal session has no time limit anymore?**

Yes, since Claude Code 2.1.288. That release changed the background command time limit so that it applies only in unattended sessions. Terminal, desktop app and VS Code sessions have no limit.

Unattended sessions are those run with `-p`, through the Agent SDK, in CI, or in the cloud, and the limit still holds there. A long background command that faces no time limit in your terminal can therefore still be subject to one when the same work runs in CI.